# A standard scan compared with Doppel's investigation agent

Doppel, a platform that stops phishing and other social engineering, runs an investigation agent that goes deeper than a standard scan. An early test from June, described in Anthropic's Doppel case study, shows the difference on one suspicious subdomain. The agent was on Claude Sonnet at the time.

| | Scanners | Doppel's agent on Claude Sonnet |
|---|---|---|
| Reading of the page | An error page | A decoy, because the "410 Gone" page still loaded content |
| Infrastructure | Zero detections | Wildcard DNS creating a separate lure per victim, found when a fabricated subdomain resolved to the same IP address |
| Scope | No scanner flagged the URL | A dozen lures aimed at employees of specific companies, plus the single abuse report that would take them all down |

The agent first works out what a suspicious site is really doing. It then pivots, searching on anything unique to the threat actor, such as a phone number, a phishing kit or a dedicated server, to find related sites and infrastructure. Confirmed findings go back to the Doppel Threat Graph, the company's map of attacker infrastructure, so a later investigation begins with more of that actor already charted.

The case study also describes the pace Doppel is up against. With AI, attackers need only minutes to make phishing pages, lookalike domains and voice clones, and they can deploy them simultaneously across email, SMS, phone and social media. Doppel Co-founder and CTO Rahul Madduluri said a defense can't keep up if it depends on someone investigating each miss and patching detection weeks later: "Our systems need to evolve at the rate attackers do."